**Can a Claude Code mod alter settings on the fly, or block someone from reading them?**

Yes. Register a hook (an event handler in your mod) for the `settings.read` event. It can change the settings that Claude Code itself or another mod reads, and it can also refuse the request for them.

One limit matters in organizations. On a Team or Enterprise login, or on a managed machine, Claude Code's built-in guard can skip a `settings.read` hook in a mod that you install yourself or load with `--plugin-dir`. When the debug log shows that the guard skipped the hook, ask your organization's administrator to install the mod as one of the organization's mods. Running when Claude Code reads settings also needs Claude Code v2.1.304 or later.